A coffee-shop chain has an internal app in which Claude turns managers' rough notes into staff training handouts. One manager, curious, asks the developer whether those notes end up teaching future versions of Claude. The developer wants a one-sentence answer for the app's help screen.

Anthropic's position supplies it: Anthropic does not train Claude models on enterprise data without explicit permission. The condition belongs in the sentence, so the help text should keep "without explicit permission" and not shorten the statement to "never."

Training and storage are separate questions, and the help screen shouldn't blur them. On Anthropic-managed storage, Anthropic stores encrypted copies of a workspace's prompts and responses. With Enterprise Frontier Safeguards (EFS), a beta Zero Data Retention (ZDR) offering for eligible organizations, Anthropic doesn't retain them. The statement about training says nothing on which of these a workspace uses.